**`session.status_idle` and `stop_reason.type`**

`session.status_idle` is the event that a Claude Managed Agents (beta) session emits when the agent has stopped and is waiting for input. Its `stop_reason.type` field gives the cause:

- `end_turn`: the agent finished its turn, or you interrupted it.
- `requires_action`: one or more tool calls need an answer from you.
- `budget_reached`: the session's tracked list cost reached its budget.

After `end_turn`, send a `user.message` event whenever you have more work for the agent.